**Need to cap concurrent turns on self-hosted Claude Managed Agents. I see two settings that look right. Which one?**

Check `store.backend` first, because each setting works with one store only.

| Store | Setting | What it counts | Default |
| --- | --- | --- | --- |
| `memory` | `limits.max_active_sessions` | Sessions running a turn at once | `64` |
| `postgres` | `scheduler.max_concurrent_turns` | Turns that one server runs at once | `128` |

Their low ends differ too. For `limits.max_active_sessions` (`CMA_LIMITS__MAX_ACTIVE_SESSIONS`), `0` removes the limit. For `scheduler.max_concurrent_turns` (`CMA_SCHEDULER__MAX_CONCURRENT_TURNS`), the minimum is `1`, so `0` is out of range. The Postgres setting also isn't the server's whole load: subagent turns get extra slots on top of it, and workflow agents have a separate limit of the same size.